**`MessageParam` factory methods in the Claude API Java SDK v3**

`MessageParam` is a union of user, assistant, and system classes in v3 (API version `2026-10-21`), and `BetaMessageParam` changes the same way. `MessageParam.builder()` and `toBuilder()` are gone, replaced by `ofUser`, `ofAssistant`, and `ofSystem`:

```java
// Before
MessageParam message = MessageParam.builder()
    .role(MessageParam.Role.USER)
    .content("Hello, Claude")
    .build();

// After
MessageParam message = MessageParam.ofUser("Hello, Claude");
```

These calls don't change: `addUserMessage`, `addAssistantMessage`, and `addSystemMessage` with a `String`, `addMessage` with a `Message` or a `MessageParam`, and `Message.toParam()`.